An industry analyst is building a timeline of how the Model Context Protocol (MCP) community organized itself around the needs of large companies. He needs a firm date for the founding document of the group that collects production deployment gaps, and he wants to know whether it has been revised.

The group is the MCP Enterprise Interest Group (Enterprise IG), and its initial charter was filed on 2026-04-13. That filing is the only entry in the charter's changelog. The charter sets the group's mission: to identify and document the requirements gaps that enterprises encounter when deploying MCP in production, and to channel them to the relevant Working Groups for specification work.

On his timeline, April 13, 2026 should be labeled as the date on which the initial charter was filed.